# Code Review: A Listener That Records an Expense

This review concerns TypeScript written against the UI State and Components Specification of the email-agent demo (`anthropics/claude-agent-sdk-demos`). In that design, UI state is persistent data held in a database. `FinancialDashboardState` has four fields: `expenses`, `income`, `categories` and `monthlyTotals`.

The submitted listener code:

```typescript
const state = await uiState.get<FinancialDashboardState>("financial_dashboard");
await uiState.set("financial_dashboard", {
  expenses: [...state.expenses, newExpense]
});
```

**Placement is correct.** Listeners belong among the writers of UI state, together with actions and component lifecycle code. UI components are the readers.

**The missing state is unhandled.** The signature is `uiState.get<T>(stateId: string): Promise<T | null>`, and the result is null when no state has that ID. Reading `state.expenses` would fail in that case.

**The write is incomplete.** `uiState.set<T>(stateId: string, data: T): Promise<void>` sets or updates the entire state. Actions and listeners are expected to work on the full object, yet this call passes only `expenses` and omits the other three fields.

The revised version:

```typescript
const current =
  (await uiState.get<FinancialDashboardState>("financial_dashboard")) ??
  { expenses: [], income: [], categories: {}, monthlyTotals: {} };

await uiState.set<FinancialDashboardState>("financial_dashboard", {
  ...current,
  expenses: [...current.expenses, newExpense]
});
```

**A follow-up question on scope.** The author asked whether a per-session dashboard means editing the state's template definition. It does not. Suffixes such as `:session:{id}` and `:global` can be part of a state ID, but the action or listener decides on them while running. This listener would build the suffixed ID itself and pass that same string to both `get` and `set`.